On macOS, a Claude Code user might run a custom MITM (man-in-the-middle) proxy with `httpProxyPort` and still need command-line tools written in Go, including `terraform`, `gcloud` and `gh`, to verify TLS certificates. Claude Code 2.1.69, released on March 5, 2026, introduced a sandbox setting that allowed this verification. It was limited to macOS and was named `sandbox.enableWeakerNetworkIsolation`.